The number 21,333 marks where a Rust developer should switch to streaming with the Claude API Rust SDK. If `max_tokens`, the output limit of the request, is set higher than that while the timeout is left at its default, a non-streaming `create()` call fails before anything is sent. A limit of 64000, for instance, is over the threshold, so such a request belongs in `client.messages().create_stream(params)`.